A developer of a podcast transcription service keeps several named AWS logins on her laptop. Before each Terraform run for her Claude setup, she exports one login's credentials by hand, and she would like to stop doing that.

The Anthropic Terraform provider can pick the login itself. On Claude Platform on AWS (`platform = "aws"`) and on Claude Managed Agents on Amazon Bedrock (`platform = "bedrock"`), it signs requests with AWS credentials. Those come from the default AWS credential provider chain, or from the AWS profile named in `aws_profile`. She names her profile in the block:

```hcl
provider "anthropic" {
  platform       = "bedrock"
  aws_region     = "us-east-1"
  aws_account_id = "123456789012"
  aws_profile    = "podcast-prod"
}
```

The same argument works with `platform = "aws"`. Whichever route supplies the credentials, they must belong to the account in `aws_account_id`.